**Q: What happened to Headstart's RAG setup once Claude could take in much more text at a time?**

Headstart removed it. RAG, or retrieval-augmented generation, fetches selected pieces of content to give to a model, while the context window is the amount of text a model can take in at once. Co-founder Nicole Hedley said in Anthropic's case study that when Claude's 200K context window was released, Headstart "ripped out the entire RAG and just put it in the context window instead and it went from 60 percent accuracy to 98. It was quicker, cheaper, better, everything." The accuracy figures are Hedley's report of Headstart's own experience, and she didn't name a model version. The case study cites the change as transforming how Headstart handles large codebases.